A developer at a ticketing marketplace is wiring two existing calls into an admin tool: one reads the compliance activity list, and the other sends a reply to a review case. The read succeeds under the tool's `List*` grant, while the reply is denied.

Each call needs a different IAM action on Claude Platform on AWS:

| Route | IAM action |
| --- | --- |
| `GET /v1/compliance/activities` | `ListComplianceActivities` |
| `POST /v1/compliance/review/cases/{id}/respond` | `RespondToAccountComplianceReviewCase` |

The wildcard matches `ListComplianceActivities` by its name. The reply action begins with `RespondTo`, so the developer adds `aws-external-anthropic:RespondToAccountComplianceReviewCase` to the role that sends replies. CloudTrail classifies these two, like every compliance action, as Management events, because they are organization-scoped control-plane operations.